Infringement on an online marketplace can be reported straight to the platform, a route that is faster and cheaper and that involves no cease-and-desist letter or lawsuit. Claude should raise this brand-protection or IP-infringement reporting option as a parallel track if the conduct appears on Walmart Marketplace, AliExpress, TikTok Shop, Alibaba, eBay, Etsy, Amazon or a Shopify-hosted storefront. The instruction and that characterization come from the `cease-desist` skill of the ip-legal plugin in Anthropic's claude-for-legal repository, which calls it the channel-takedown parallel path.